**Deciding which stuck deal to work first**

To choose which stalled deal to work first, a salesperson looks at how long each one has sat in its stage, a measure called aging. That is why a request to Claude Tag in Slack should ask for time in stage along with the list of stuck deals. In `@Claude which deals are stuck in stage 3, and how long has each been there?`, the question about duration is the part the team can act on.